Does a self-hosted Claude Managed Agents server that stores Files API contents in an S3 bucket need the Region spelled out? Not when `AWS_REGION` is set, because the server uses that value as the default. Without `AWS_REGION`, the operator must give the bucket's AWS Region in `files.store.s3.region` (`CMA_FILES__STORE__S3__REGION`). The bucket name never has a fallback and goes in `files.store.s3.bucket` (`CMA_FILES__STORE__S3__BUCKET`). These two keys belong to the `s3` value of `files.store.backend`, which works only with `store.backend: postgres`.